# Stateful sessions and the data terms of dynamic workflows

Claude Managed Agents organizes an agent's work into sessions. When dynamic workflows are enabled, the agent on a session's primary thread can write a workflow, a program that runs many agents and combines their results. The server executes that program in the background, on session threads that it creates as they are needed. The feature is in beta.

A session is a stateful resource. Its transcript is kept in storage, and it remains there until you delete it. The end of a workflow run (one execution of a workflow) is a different event from deletion, so a developer who wants a transcript gone has to delete it.

Two eligibility statuses describe how data from this feature is handled.

The first concerns zero data retention, abbreviated ZDR. Dynamic workflows are not eligible for it. One exception is stated: self-hosted Managed Agents under Legacy ZDR. Both parts of that phrase are conditions, since the exception names a self-hosted deployment and it names Legacy ZDR.

The second concerns HIPAA. Managed Agents is not eligible, and the status extends to each Managed Agents sub-feature. No exception comparable to the ZDR one is stated. Work that depends on HIPAA eligibility therefore can't be done with dynamic workflows or workflow runs.

These terms are attached to three endpoints:

* `/v1/agents`
* `/v1/sessions`
* `/v1/environments`

All three carry the same pair of statuses: ineligible for HIPAA, and ineligible for ZDR apart from the self-hosted Legacy ZDR case.